**Storage and Safety Cases: two EFS steps that change on Bedrock**

*Scoping our EFS work on Amazon Bedrock. Can I estimate the storage and Safety Case parts straight from the Claude Platform pages?*

Not as written, because both differ. On Amazon Bedrock, storage for Enterprise Frontier Safeguards (EFS) is set up through AWS: you save a bucket and key on each end customer's project, not on your account, with `aws bedrock put-project-data-retention-storage`. Safety Cases, which are raised when automated review finds possible misuse, arrive only as files. Each Case file appears in the bucket under `review-cases/` and lists the flagged transcripts. Whoever holds the bucket investigates and, within 7 calendar days of the Case's arrival, saves a response as `review-responses/CASE_ID.json`.